**Removing the graders does not settle everything**

A developer strips the auditor agent and the client-side re-check loop from a document Q&A agent on Claude Managed Agents (beta), since extra passes multiply the cost of every answer for agents that handle questions singly. One component is untouched by that cleanup: the one the agent consults in the middle of its turn. This is the advisor. It is not an extra pass, so keeping or adding it is its own decision.